Deciding the order in which a group of Claude Cowork users receives training, office hours, and self-serve resources is a planning task for the rollout team, and it is done cohort by cohort. The resulting plan is called an enablement program. Claude Academy includes a resource for designing it among the materials that help an organization train its team on Cowork.